**Q: A coworker told me Claude Desktop won't take Excel files, so I've been exporting everything to CSV first. And what about old .doc files?**

Your coworker's information predates Claude Desktop v1.37937.0, released on 2026-08-25. Before that release, Excel spreadsheets were refused. Version 1.37937.0 added support for both the .xlsx and .xls formats, with the spreadsheet attaching as text, so on that version or later the CSV export step isn't needed just to get a workbook accepted.

Legacy Word documents gained support in the same release. A .doc file, the older Word format, started opening in Claude Desktop the same way a .docx file does.